If a CLI in a Claude Managed Agents sandbox rejects its vaulted API key before making any network call, the cause is a local format check. The tool expects something like an `sk-` prefix, but all it can see is an opaque placeholder. The real value of an `environment_variable` vault credential is swapped in only at egress, once the outbound request has left the sandbox, and a startup check runs earlier than that.